# Decision guide: which user-input mechanism in the Claude Agent SDK?

An agent built on the Claude Agent SDK, in Python or TypeScript, can get input from a person in several ways. Begin with the default pair. The permission callback (`canUseTool` in TypeScript, `can_use_tool` in Python) receives tool approval requests, and the `AskUserQuestion` tool lets Claude pose multiple-choice clarifying questions. Together they cover most approval and clarification scenarios. Streaming input and custom tools are the SDK's two other routes, and they suit needs that the pair does not.

| What you need | What to use |
| - | - |
| Approve or deny a tool call | `canUseTool` callback |
| Let Claude ask which option the user prefers | `AskUserQuestion`, handled in `canUseTool` |
| Cancel the agent or redirect it while Claude is working | Streaming input |
| Show a form, wizard or multi-step workflow | Custom tools |
| Connect to an existing ticketing, workflow or approval platform | Custom tools |
| Offer a code review interface or deployment checklist | Custom tools |
| Ask a question that you wrote yourself | Your application logic |

Three rows are easy to get wrong. A "Stop" button belongs to streaming input, because interrupting mid-task means sending a cancel signal or a change of direction while work is under way. A wizard with several linked screens goes beyond the multiple-choice format of `AskUserQuestion`, so it calls for a custom tool, which is a tool you define for your own application. A fixed prompt such as "Which project should we open?" cannot be authored through `AskUserQuestion`, since Claude generates both the questions and the options there. Ask it from your own code.